**How a verdict is recorded for each RAG answer**

Measuring end-to-end accuracy requires a pass or fail decision for every question. In the run recorded for Anthropic's Claude Cookbook RAG (retrieval augmented generation) guide of July 2, 2024, Claude 3 Haiku produced the Generated Answer and Claude 3.5 Sonnet checked it against the Correct Answer. A failing verdict looked like this:

```xml
<content>
<explanation>The Generated Answer is incorrect. ...</explanation>
<is_correct>false</is_correct>
</content>
```

The reasoning sits in `<explanation>`, the true-or-false decision sits in `<is_correct>`, and the enclosing block is `<content>`.